The connector version of the sign-in request starts from the regular request for signing in with Claude (a Beta Service), which goes to `auth.claude.com` and asks who the person is. During connector sign-up, your authorization server sends the redirect URI that points to that authorization server. It also takes nothing from Claude's request, the separate authorization request in which Claude asks your server for access: none of that request's values may be reused in yours.